A front-end designer had a screenshot of a broken layout, the stylesheet that caused it, and a tool server she wanted to try for a single session only. She needed all three in front of Claude quickly.

Claude Code 0.2.75 added a way to do each. An @-mention of a file adds that file directly to the context, so she types `@` and the stylesheet's name. Image files can be dragged in or copied and pasted directly into the prompt, which handles the screenshot. For the MCP server, an external server that supplies tools to Claude, she starts a one-off run by pointing to its config file:

```bash
claude --mcp-config <path-to-file>
```